**Can I lower the auto-compact window for a single subagent in the Claude Agent SDK? I'm on Python but could switch.**

Only the TypeScript SDK offers this field. `autoCompactWindow` in an `AgentDefinition` lowers the auto-compact window for that agent when it runs as a subagent. The value is a token count of `100000` or more, and the field requires TypeScript Agent SDK v0.3.296 or later. The Python SDK's `AgentDefinition` doesn't have it, so using this field means moving to TypeScript. Here it's set to the lowest accepted value:

```typescript
const agents = {
  "research-assistant": {
    description: "Explores many files and summarizes them.",
    prompt: "You explore the codebase and report concisely.",
    autoCompactWindow: 100000
  }
};
```